**Q: I've run Poptin campaigns for years. Which part of the Pop Ups & Forms - Poptin plugin for Claude makes changes, and how far does it go?**

That is the `manage-poptin-popups` skill, one of two skills in the plugin. It inspects and manages Poptin popups and embedded forms that already exist. The actions it includes are renaming, pausing, resuming, changing the domain and deleting. For example, taking a finished campaign's popup out of service could mean pausing it or deleting it, and both fall to this skill.

The skill has a second use as well: it explains the current limits on popup creation and design. A question about building a new popup or changing how one looks is therefore also handled by `manage-poptin-popups`, which explains those limits.